**Skill chaining in Claude Code**

Skill chaining lets one message typed at the Claude Code terminal prompt begin with several skills. A skill is a prompt handed to Claude and invoked by its slash name.

```
/skill-a /skill-b do XYZ
```

This message loads both `/skill-a` and `/skill-b`, and each of them receives the trailing text `do XYZ` as its arguments. The limit is six skills in one chain.